An astronomy club's event site runs on Python, and its developer wants a small function that decides whether a return from the Claude login can be trusted. Her draft tests for errors first and compares the random value with `==`.

For Sign in with Claude, a Beta Service, the order is `state`, then `iss`, then `error`, and the code is read last. Here `stored` holds the values saved in this browser's session when the sign-in began, and `params` holds the callback's query parameters:

```python
import secrets

def check_callback(stored: dict, params: dict) -> str:
    if not secrets.compare_digest(
        params.get("state", "").encode(), stored["state"].encode()
    ):
        raise ValueError("state does not match")
    if params.get("iss") != "https://identity.anthropic.com/users":
        raise ValueError("iss does not match")
    if "error" in params:
        raise PermissionError(params["error"])
    return params["code"]
```

A `state` or `iss` failure should redirect to an error page. The returned code is single-use and expires after 5 minutes.